**Q: Need audit events for just one Claude for Government organization. Where do I make the key?**

Open the organization admin portal for that organization, go to **Settings > Admin API keys**, and create a key with **Compliance activity feed** selected. That key authenticates requests to the Claude for Government Compliance API, the read-only endpoint that returns audit events such as sign-ins, role changes and seat assignments.

The key's scope comes from where it was created. A key made in the organization admin portal returns events for that organization only, regardless of who holds it. Even in the hands of a tenant administrator, it reads just that one organization's activity. Copy the key when it appears, because it is shown only once.